**Remove one problem and the average saving vanishes**

A mean is sensitive to a single long task. On Anthropic's physics set, one problem kept the unmodified Claude Opus 5.5 single agent running code for about 30 minutes per attempt, and shortening it accounted for the whole 14% drop in average time. Excluding it, average time is about the same either way, and the typical problem ran only 7% faster. The change under test was showing the model elapsed time, through a clock on each request and a "time matters" sentence.